Whether genetic testing will happen must be stated either way: the protocol says that it will be performed or that it will not. This requirement sits in Section 10.1.4 of FDA-Clinical-Protocol-Template.md, the FDA/NIH template in the clinical-trial-protocol skill of Anthropic's anthropics/healthcare repository. Writers looking for more on the future use of study records are sent from there to Confidentiality and Privacy (10.1.3) and Data Handling and Record Keeping (10.1.9).